**If I pause a deployment, does its list of upcoming run times still get filled in?**

It does. In the `anthropic_beta_deployments` data source of the Anthropic Terraform provider, `items.schedule.cron.upcoming_runs_at` is a list of strings with up to 5 timestamps of upcoming cron occurrences. The list is non-empty for both active and paused deployments. For a paused one, the times reflect what the schedule would do if the deployment were unpaused, so a filled list does not tell you that the deployment is active. The list becomes empty once the deployment is archived, which is when `archived_at` is set.